To sandbox the sessions that Claude Code's Remote Control server starts, change a settings file and leave the command line alone. Adding `--sandbox` after `claude remote-control` doesn't work, because the command rejects that flag with the error `--sandbox is not supported by claude remote-control`. Sandboxing for those sessions is switched on by giving the value `true` to the setting `sandbox.enabled`.